**The fake `$HOME` sandbox in claude-for-msft-365-install**

The fake `$HOME` is the test sandbox used by the `verify` skill of Anthropic's claude-for-msft-365-install plugin. Every macOS script in the plugin resolves Office paths from `$HOME`, so overriding that variable redirects a script to a throwaway directory. There the destructive `--apply` paths can be exercised without touching real Office data. The skill creates `wef` folders for Excel, Word and Powerpoint and plants dummy manifest files in them.

```bash
S=<scratchpad>/sandbox
for app in Excel Word Powerpoint; do
  mkdir -p "$S/Library/Containers/com.microsoft.$app/Data/Documents/wef"
done
printf '<x/>' > "$S/Library/Containers/com.microsoft.Excel/Data/Documents/wef/aaaaaaaa-1111-1111-1111-111111111111.manifest-a.xml"

HOME=$S ./scripts/clear-addin-cache.sh
```